**I ran the reminder notebook from the Claude Academy Vertex AI course and it seemed to work. So a reminder is now scheduled on my computer, right?**

Nothing has been scheduled. In the Python reminder example from the course on Claude with Google Cloud's Vertex AI, the `set_reminder` tool function is only a placeholder. It prints the timestamp and the content as confirmation, and it does not set a system reminder.

For the course's test request, a doctor's appointment 177 days after January 1st, 2050, the function prints:

```
Setting the following reminder for 2050-06-27T00:00:00: Doctor's appointment
```

That line shows that Claude called `set_reminder` with the calculated date and the reminder text. The printout is all the placeholder does.